"Does anyone actually act on these dashboards?" a finance director asks when a colleague proposes tracking AI adoption by team. Anthropic's Jamf case study offers three examples. Jamf, which manages and secures Apple devices, had its AI program team build an interactive department scorecard with Claude, an HTML dashboard drawing on Okta, the learning management system, usage reports, and Jira. According to the case study, the scorecard drove specific decisions. It identified a department that had low access even though its training completion was strong. It surfaced a training gap, which led to a gamification initiative. It also helped Jamf redistribute licenses to the employees who needed them. These results came during Jamf's company-wide rollout of Claude Enterprise.